**Q: When Claude hits the token limit mid-answer, the response simply ends. Can it pause instead?**

It can, if you opt in. The Claude API's beta Messages API (`POST /v1/messages`) has a `resumption` parameter that pauses the turn at a limit:

```json
{"resumption": {"type": "enabled"}}
```

The setting covers four kinds of stop: `max_tokens`, the server timeout, `pause_turn` and a refusal. A response that stops in one of these ways leaves any incomplete block out of `content`, and `stop_details.resumption` says whether a token continues the turn. Check that field each time instead of assuming that a token exists.

What you see today is the default, `{"type": "disabled"}`, which ends the response at a limit and returns no token.